`bun build --compile` turns an application into a single-file executable, and inside that executable the TypeScript Agent SDK cannot resolve its bundled Claude Code CLI binary at runtime. `require.resolve` does not work in the executable's `$bunfs` virtual filesystem, so the SDK throws `Native CLI binary for <platform>-<arch> not found`. The workaround has three steps: embed the platform binary as a file asset, extract it to a real path at startup with `extractFromBunfs()`, and pass that path to the `pathToClaudeCodeExecutable` option.